**What to check in the interpreter setup before moving to `anthropic` 1.x**

A Claude API project that still declares support for Python versions below 3.10, or tests against them in CI, needs attention before it leaves the 0.x line of the `anthropic` Python SDK. Bumping the requirement and regenerating the lockfile covers only the dependency side of the work. The supported-version declaration and the list of interpreters in CI may both need raising, and that choice belongs to whoever owns the project. The cause is the SDK's new floor: `anthropic` 1.x requires Python 3.10 or newer.